**Including a feature's helper header in the Zoom Video SDK for Linux**

When a developer wants the helper header for chat, recording or live transcription in the Zoom Video SDK for Linux, the file name can usually be built from the feature word. The words `chat`, `recording` and `livetranscription` work this way, as do `user`, `audio`, `video`, `share`, `livestream`, `phone` and `video_source`. Each one fills the slot in `zoom_video_sdk_<feature>_helper_interface.h`, a pattern that most but not all helper headers use. The Zoom plugin's Linux API reference, in Anthropic's knowledge-work-plugins repository, places these files under `helpers/`.

```cpp
#include "helpers/zoom_video_sdk_chat_helper_interface.h"
#include "helpers/zoom_video_sdk_recording_helper_interface.h"
#include "helpers/zoom_video_sdk_livetranscription_helper_interface.h"
```